### How settled is Claude Platform OAuth?

**Asked by an engineering lead:** I'm reviewing a design that depends on Claude Platform OAuth for linked billing. Can I treat the interface as frozen, and which terms cover it?

**Answer:** Don't treat it as frozen. Claude Platform OAuth is a Beta Service, meaning prerelease software, and its endpoints, parameters and behavior can change while the beta lasts. Anthropic also cautions that it might not be suitable for production use, so weigh that in the review.

Two sets of terms apply. One is your own agreement with Anthropic, such as the Commercial Terms of Service (anthropic.com/legal/commercial-terms). The other is the Service Specific Terms (anthropic.com/legal/service-specific-terms).